**There's already an `mnt` entry. Append mine anyway?**

*Setting up macOS for self-hosted Claude Managed Agents memory stores (beta), and `cat -et /etc/synthetic.conf` shows a line beginning with `mnt`.*

No. Don't append in either possible case, but read the line closely, because the next move differs. In this output, `^I` stands for a tab and `$` for a line end. If you see exactly

```
mnt^ISystem/Volumes/Data/mnt$
```

then the mapping the worker needs is already there, and you can proceed to creating the `/mnt` link with `apfs.util -t`. If the line starts with `mnt` but reads any other way, stop the setup. Something else on that Mac has already defined `/mnt`.